# Troubleshooting single sign-on on a self-hosted Claude Managed Agents server

These entries cover the `auth` settings of a self-hosted Claude Managed Agents server, where each item in `auth.issuers` describes one OpenID Connect issuer whose tokens the server accepts.

## Tokens from a configured issuer are not accepted

Decode a token and compare its `iss` claim with the entry's `issuer_url`. The two must be identical.

## The server can't get signing keys

Key fetching involves two hosts: the one in `issuer_url`, and the one that the issuer's discovery document gives as `jwks_uri`. An outbound allow list that admits only the first is incomplete, so add both.

If the server should not reach the issuer at all, set `jwks_file` in the entry to the path of a JSON Web Key Set file. Signing keys then come from that file, and the server never contacts the issuer.

## Admin CLI commands fail after a settings change

Look for `auth.refuse_server_api_key: true`. With that value, the server API key is refused on every route, and each admin CLI command that takes the key fails. This is the setting's intended effect. The default is `false`, and `true` needs one or more issuers. The setting has no environment variable, so check the YAML settings file.

## Terminal login is misconfigured

Terminal login uses the application whose client ID is in `login_client_id`. Check for two mistakes:

- More than one issuer sets `login_client_id`. Only one may.
- An entry sets `login_scopes` without `login_client_id`, which it depends on. When `login_scopes` is unset, the login requests `[openid]`.

## After any fix

Restart the servers. On Docker Compose, run `docker compose restart cma-server`, then confirm that `docker compose ps cma-server` shows `healthy`, because the restart succeeds even if the server can't start.